The owner of a small HVAC company tried to set up AI that works inside his everyday business software, found the first hour confusing, and closed his laptop. He wonders if the effort pays off.

Lina Ochman, Anthropic's Head of U.S. SMB, wrote in September 2026 that getting started with Claude Cowork was the hardest part for many attendees of the Claude SMB Tour. Her explanation was that Cowork is a new way of working: it brings AI and agents into common small business tools such as Microsoft 365, PayPal and Intuit QuickBooks, and any new tool often has a steep learning curve. She also said that once attendees set up Claude Cowork and implemented a first workflow, the impact was near instant. Her examples of a first workflow were building a virtual chief-of-staff and automating payroll.